**A habit of appending text breaks when a server tool is still open**

Some tool loops on the Claude API always add a sentence after the tool results, and that works while Claude calls only client tools. It stops working once the same assistant turn also contains a server tool call with no result block yet. The extra sentence closes the turn prematurely, and for a server tool that Claude invoked directly, the API answers with a 400 error identifying that unresolved tool. Before building the reply, check for such an open call; if one exists, send a user message made of `tool_result` blocks and nothing more.